**I filled in `mcp_servers` on my Claude Managed Agents agent and figured that was the whole setup. A colleague says the `tools` array needs something too. Is she right? We're on the Ruby SDK.**

She is. An agent that uses an MCP server also lists an `mcp_toolset` entry in `tools`, and that entry's `mcp_server_name` repeats the `name` you gave the server in `mcp_servers`. It can share the array with the built-in toolset, `agent_toolset_20260401`:

```ruby
agent = client.beta.agents.create(
  name: "GitHub Assistant",
  model: :"claude-opus-5-6",
  mcp_servers: [{type: "url", name: "github", url: "https://api.githubcopilot.com/mcp/"}],
  tools: [
    {
      type: "agent_toolset_20260401",
      default_config: {permission_policy: {type: "auto"}},
      configs: [
        {name: "web_fetch", enabled: false},
        {name: "web_search", enabled: false}
      ]
    },
    {type: "mcp_toolset", mcp_server_name: "github"}
  ]
)
```

The string `"github"` appears twice, and the two uses match. No credentials appear here; sessions bring them in a vault.